# How to add Amplitude to Claude Tag by signing in to Amplitude

Claude Tag can hold an Amplitude connector, a credential that Claude uses on behalf of the organization to answer product-analytics questions in channels. These steps cover the sign-in route, where Claude acts as an Amplitude user through Amplitude's hosted MCP (Model Context Protocol) server. The route works with Amplitude's US data center only. Have a dedicated Amplitude user ready, because you shouldn't sign in with your own account.

1. Go to **Organization settings > Claude Tag > Claude's connectors** and click **Add**.
2. Select **Amplitude**, select **Sign in to Amplitude as Claude**, and click **Continue to Amplitude**. The connect form opens.
3. Read the server address on the form. The option displays `https://mcp.amplitude.com/mcp`, which is the MCP server that the sign-in grants access to. You don't need to type an allowed host, since the form sets it to that server for you.
4. Pause before signing in if Amplitude should reach only some channels. The first credential added for a service from the **Claude's connectors** tab is on in every workspace and channel the moment it's saved, so work out where the connector applies now.
5. Click **Sign in with Amplitude** at the bottom of the form. A sign-in window opens. When no window appears because the browser blocks pop-ups, allow pop-ups for claude.ai and click **Sign in with Amplitude** a second time.
6. Sign in as the dedicated Amplitude user and approve access.

Completing the sign-in is what saves the connector. After the window closes, Amplitude's connector page opens and shows the new credential with a **New** label.